# Comparison: `/plugins` and `/external_plugins`

The GitHub repository anthropics/claude-plugins-official keeps plugins in two top-level folders. They differ in who wrote the contents and in how the contents came to be there.

| | `/plugins` | `/external_plugins` |
|---|---|---|
| Main contents | Internal plugins | Third-party plugins added before submissions moved to claude.ai/directory/manage |
| Anthropic's part | Developed and maintained by Anthropic team members | Anthropic's channel plugins are stored here |
| Named items | `/plugins/example-plugin`, the reference implementation | Discord, fakechat, iMessage and Telegram channel plugins |

**`/plugins`.** Everything in this folder is Anthropic's own work. Anyone who wants a model to study can read `/plugins/example-plugin`, which the repository's README names as the reference implementation. Each pull request triggers a check of every folder in `/plugins`. That holds even for a folder with no entry in `marketplace.json`, the file under `.claude-plugin/` that lists the marketplace's plugins.

**`/external_plugins`.** The folder's name does not describe all of its contents. One group is third-party plugins, which date from the period before submissions moved to claude.ai/directory/manage. The other group is Anthropic's: the four channel plugins for Discord, fakechat, iMessage and Telegram. Someone looking for Anthropic's Telegram channel plugin therefore finds it in `/external_plugins`.

**The boundary of the checks.** The repository's checks cover the plugin folders kept in anthropics/claude-plugins-official. They do not extend to plugins that are hosted in other repositories.